A library-catalog agent answers questions correctly, but its developer cannot tell whether the new login setup is doing the work or the tool would respond anyway.

For workload authorization grants (beta) in self-hosted Claude Managed Agents, where the server gets an OAuth token per agent through a `wag` vault credential, the first two tests address this. They run in order, before agents rely on the grant.

First, start a session with only the vault holding the `wag` credential and ask for an MCP tool. If the tool call waits, confirm it. The session's events must include an `agent.mcp_tool_result` event containing the tool's answer.

Second, repeat with no vault at all. This time a `session.error` event must show `no credential is stored` for the catalog MCP server's entry. Three further tests, covering refusals and logs, come after these two.